**Optimizing the wait for the first token**

A team cares about how soon output starts appearing in its Claude API app, and each eval task makes several calls. Only the first call's value is recorded for the task. Had the team chosen time to finish, the seconds for the entire task would be recorded. Ranking configurations takes one more step, since the hill-climb report displays only a mean: read the rows in `results.jsonl` and calculate the percentile that was chosen. The field in each row that carries the timing is `latency_s`.